**Q: Our team's Claude Code plugin uses an npm source that's really a git repo. I was sure that was fine, but the install gets refused. Bug?**

It's intentional. Claude Code 2.1.286, released September 30, 2026, changed plugin installs to refuse npm sources that are git repositories or folders. An npm source of either kind was turned away from that version on.

The same release tightened dependencies too: a plugin's dependencies were installed only from registry packages. So there are two things to check in your plugin. Its npm source must not be a git repository or a folder, and anything it depends on needs to be a registry package in order to be installed.